A junior developer, Wen, pastes a list of five server names into a request so that Claude can call all of them with one token. The API rejects the whole request with HTTP 400, and she wonders whether she asked for too many.

The count is fine: the `allowed_hosts` field of the beta Claude Tag Create Bundle Credential endpoint (`POST /v1/organizations/claude_tag/bundles/{bundle_id}/credentials`) accepts 1 to 100 entries. That field lists the hosts to which Claude Tag sends the credential, a secret stored on a Bundle. Her response carries `credential_host_not_allowed` in `error.details.error_code`, which means that the request includes a host that no credential may reach. Wen needs to find that host, remove it and send the request again. A different code, `credential_host_restricted`, covers hosts that are affected by an organization's own network rule.